**Q: Is there an Admin API step that hands me the Terraform for EFS storage on Google Cloud, so my pipeline never needs a browser?**

You still need the Claude Console once. For Enterprise Frontier Safeguards (EFS, in beta) customer-owned storage on Google Cloud Storage, the Admin API route has four stages, in this order:

1. Register your bucket with the Admin API.
2. Download the Terraform file from the Claude Console.
3. Apply the file.
4. Activate your bucket with the Admin API.

Only the first and last stages are API requests, so plan for an Organization Admin to fetch the file in between. Registering creates Anthropic's record of the bucket and nothing in Google Cloud.

Teams that skip the API do everything from the Console: download the file, apply it, and test the result.